# Design note: showing an MCP implementation in a user interface

This note covers how a client on Model Context Protocol schema 2026-07-28 should present an `Implementation` object, the structure that describes an MCP implementation.

## Data the interface can count on

Only two fields are required, and both are strings: `name` and `version`, the latter being the version of the implementation. The remaining four, `icons`, `title`, `description` and `websiteUrl` (the URL of the implementation's website), are optional. The layout therefore has to work when it receives nothing more than this:

```json
{ "name": "ExampleServer", "version": "1.0.0" }
```

## Choosing the label

The `name` field is meant for programmatic or logical use, although past specs used it as a display name. The field written for people is `title`, which targets UI and end-user contexts and should be understandable even to someone who does not know the domain's terminology. The label shows `title` when it exists and falls back to `name` otherwise.

A component that also labels tools needs one more step. When a `Tool` has no `title`, its `annotations.title` should take precedence over `name` if it is present.

## Icon formats

The `icons` field is an array of sized `Icon` objects that the client can display. A client that renders icons takes on format obligations at two levels:

- **MUST support:** `image/png` and `image/jpeg` (along with `image/jpg`), both safe and universally compatible.
- **SHOULD support:** `image/svg+xml`, which is scalable but requires security precautions, and `image/webp`, a modern and efficient format.

These obligations apply only to clients that support rendering icons.